**Your token source isn't covered by built-in sign-in**

Suppose an organization hands out inference tokens through an internal secret broker, a command-line tool, or its own SSO flow, and none of the interactive sign-in options built into Claude Desktop on 3P reaches that source. The organization can provide an executable that obtains the token and prints it to stdout, and the app runs that executable when it needs a credential. This mechanism is the credential helper.